An e-commerce manager inherited a catalog where some pages are linked from nowhere, product photos lack descriptions, and addresses carry long strings of parameters. He asks whether a search review would catch any of this. The on-page checklist in the `/seo-audit` skill, from Anthropic's Marketing plugin in anthropics/knowledge-work-plugins, covers all three on key pages. For internal linking, it checks that pages link to related content, identifies orphan pages, and looks for descriptive anchor text, the clickable wording of a link. For image alt text, it checks that all images have descriptive alt attributes, with keywords included where relevant. For URL structure, it looks for clean, readable addresses that include keywords and avoid excessive parameters or depth. These checks run as part of the default full site audit.